**Q: A tester on the Claude mobile app added our connector and got no sign-up prompt. Bug in our server?**

Probably not. In signing in with Claude (beta), the **Continue with Claude** dialog box never appears for some people, including those on the Claude mobile apps and members of Claude Enterprise organizations. Your tester is in the first group.

If nobody sees it anywhere, check whether it is enabled: the dialog box is off for a listing until you ask Anthropic to turn it on. Once it's on, it shows up in Claude when someone adds your connector from its listing or from a suggestion in a chat.